**Model access for Anthropic models is approved in our Bedrock console. That's the last gate before calling Claude Opus 5.6, right?**

There is one more. Claude Opus 5.6 is a Covered Model, and you should call a Covered Model on Amazon Bedrock only after confirming that you meet its data retention requirement. Covered Models need 30-day data retention unless you qualify to use them with zero data retention.

Without confirmation of zero data retention from Anthropic or AWS, Claude Opus 5.6 runs only in a retention mode that keeps prompts and responses, such as `aws_review`. If retention is turned off and your account isn't confirmed, Amazon Bedrock rejects the request. To turn on 30-day retention, follow the instructions on the model's card among AWS's Anthropic model cards.